**A note that exists for one request only**

A harness puts "finish the current step first" into a user turn, then a regex deletes the tagged note before the following call. The reverse also happens: text is slipped into a turn that was already sent. Either alters the history that the Claude API's preserved thinking check compares for replayed `thinking` blocks. `prefix_diff.py`, which diffs a request pair, shows `messages[i] (user) content[j] (text) removed` or `inserted`. The patterns are `reminder_stripped`, `history_block_stripped` and `block_inserted` (kinds `blocks_removed` / `blocks_inserted`).